An app that checks ID tokens from signing in with Claude, currently a Beta Service, needs the issuer value and the signing keys. The discovery document supplies the first directly: `https://identity.anthropic.com/users` appears under `issuer`. For the keys it supplies a location, `https://identity.anthropic.com/users/jwks.json`, and the app is meant to fetch them there, not embed copies in its code. The field holding that location is `jwks_uri`.